# Post-incident review: failed requests after a Claude Sonnet 5.6 cutover on Google Cloud

This review describes an illustrative incident in a Messages API service that summarizes meeting notes.

**What happened.** The team replaced Claude Sonnet 4.5 with Claude Sonnet 5.6 by editing one configuration value. Requests began returning errors, and the change was rolled back.

**First suspect: the model ID.** An engineer guessed that the Google managed version of Claude Models on Google Cloud needed a special string. It does not. The Google managed version, the Anthropic managed version and the Claude API all use `claude-sonnet-5-6`.

**Cause 1: leftover settings.** The service set `temperature` and ended `messages` with a prefill, which is an assistant turn written by the caller for the model to continue. Coming from Claude Sonnet 4.5, Claude Sonnet 4 or Claude Haiku 4.5, four things return errors on Claude Sonnet 5.6: sampling parameters (`temperature`, `top_p`, `top_k`), prefill, thinking budgets and forced tool use (a tool choice of `any` or `tool`). For Claude Sonnet 4.6 code, the settings that begin to fail are thinking budgets, sampling parameters and forced tool use.

**Cause 2: the orchestration framework.** It adjusted requests according to model ID, and the installed release did not recognize `claude-sonnet-5-6`. A framework or gateway in that state might send settings the model rejects.

**Also missed.** The service had never requested thinking, and the team assumed it would stay off. On Claude Sonnet 5.6, thinking is always on. That is the biggest change from Claude Sonnet 4.6, Claude Sonnet 4.5, Claude Sonnet 4 and Claude Haiku 4.5.

**Actions.** Remove `temperature` and the prefill, upgrade the framework to a release that recognizes the new ID, and test response handling before the next cutover.